**Allowing a site for Claude Science sandbox code**

Allowing a site lets Claude Science code in the sandbox, on a machine you connected, reach a website it otherwise can't. You do it by asking Claude to allow that site. If the machine's admin limits sites, or Claude Science uses your organization's proxy, ask for permitted sites one at a time. Claude can allow sites without asking you to confirm in two cases: in **Auto** mode, or when you chose **Always allow** for an earlier site.